A package in the `servers/` directory of the anthropics/healthcare GitHub repository is an npm or PyPI artifact. The directory's README says explicitly that such packages are "not installable plugins." They are customer-hosted MCP (Model Context Protocol) servers that run via `npx` or `uvx` and that a plugin references by `command` in its `.mcp.json`. None exist in the directory yet, according to the README.